The `anthropic-sdk-go` repository holds Anthropic's Go SDK, which has beta bindings for Claude Managed Agents. Its path to agents is written with a capital B and a capital A:

```go
client.Beta.Agents
```

Managed Agents event types in the Go SDK are named with the `BetaManagedAgents` prefix, so they match the pattern `BetaManagedAgents*`. The types and their method signatures can be read at `https://github.com/anthropics/anthropic-sdk-go`.